An agent for a sneaker resale platform delegates image-caption work to a helper agent. Someone retired the helper during a cleanup, and the next morning's job never started.

In Claude Managed Agents (beta, header `managed-agents-2026-04-01`), the morning job is a scheduled deployment, which starts sessions on a cron schedule, and the helper is a subagent. When the deployment's agent references an archived subagent, the next trigger records a failed run with `error.type: "agent_archived_error"` and pauses the deployment.

The repair has three steps, in order:

1. Update the agent to remove or replace the archived subagent.
2. Update the deployment, passing the same agent ID again in `agent`, to move it to the agent's latest version.
3. Unpause the deployment.

Steps 2 and 3 in Python:

```python
client.beta.deployments.update(deployment.id, agent=agent_id)
client.beta.deployments.unpause(deployment.id)
```